Priya has spent two days adding a discount calculator to an online shop. Before opening a pull request, she usually pastes her diff into a chat and asks whether anything looks broken, a habit that takes a lot of copying and pasting.

She already works in Claude Code, which has a command for this job. At the prompt of the session where she is working, she types:

```text
/code-review
```

Claude reviews the changes on her branch, looks for correctness bugs, and reports what it found in the same conversation. She can then ask Claude to fix those findings. Her teammate types `/review` out of habit and gets the same review, because `/review` is an alias of `/code-review`.